A support lead at a bike retailer uses a short instruction to sort tickets and wants the model to explain its choices. Anthropic's AI agents solutions page shows a prompt-improvement example for this case. The starting prompt is brief:

```
Classify all customer support tickets into the most relevant category. Here is the list of categories to choose from: {{CATEGORY_LIST}} Here is the content of the support ticket: {{TICKET_CONTENT}}
```

The improvement request is "Please include a rationale for the classification." The longer result assigns a specialist role, wraps each variable in XML tags and lists steps to follow. These excerpts show all three changes:

```
You are an AI assistant specialized in classifying customer support tickets.

<category_list>
{{CATEGORY_LIST}}
</category_list>

<ticket_content>
{{TICKET_CONTENT}}
</ticket_content>

Please follow these steps to complete the task:
– Carefully read and analyze the ticket content.
– Consider how the content relates to each of the available categories.
– Choose the most appropriate category for the ticket.
– Provide a detailed explanation of your reasoning process.
```

The last step answers the request for a rationale.